**Q: Computer use needs a beta header, right? Which one goes with `computer_toolset_20260801`?**

None. The beta headers belong to the earlier versions of Claude's computer use tool, and requests with the `computer_toolset_20260801` toolset go without one. When migrating, delete whichever you send today: `anthropic-beta: computer-use-2025-11-24` or `anthropic-beta: computer-use-2025-01-24`.

If you use an SDK, take out the option that passed the header. It's generally called `betas`; in C# and Go it's `Betas`, in Java `.addBeta()`, and in Rust `.add_beta()`. Then switch your call from the beta namespace to the standard client's Messages API. Do this along with the other migration steps, such as changing the tool's `type`.